**A slow settings write after choosing a model in Claude Code**

Three seconds is how long Claude Code's write of a new default model to `~/.claude/settings.json` can run before Claude Code reports the result as unconfirmed. Passing that mark doesn't mean failure, because the write keeps going in the background and may yet succeed. You can verify by seeing what model the following session opens with, or you can repeat `/model <name>`. The notice for this situation ends with `couldn't confirm it was saved as your default (~/.claude/settings.json is still being written)`.